A headless bot or server-side program on Linux uses the Zoom SDK through direct C++, while a Linux desktop app built on Qt or GTK uses native C++. For a WPF, WinForms or .NET app on Windows, the route is a C++/CLI wrapper that C# code calls. These three pairings of use case and approach come from "SDK Wrappers and GUI Integration", a guide in the Zoom plugin within Anthropic's knowledge-work-plugins repository.